A script at a fleet maintenance software firm fails while pointing a Claude workspace at the firm's bucket. The developer fears the workspace is half-configured and starts writing rollback logic.

Reading the error comes first. When an Admin API request to attach a customer-owned storage bucket for Enterprise Frontier Safeguards (EFS, in beta) fails, check `error.details.error_code`. The listed attach codes are `human_review_on_with_external_storage`, `approval_required`, `baa_confirmation_required`, `workspace_policy_violation`, `transcripts_storage_required`, `storage_not_attachable`, and `storage_profile_mismatch`. A request that fails with one of these changes nothing, unless its `message` lists changes that were saved.

The script should record both the code and the `message`. For `storage_not_attachable`, for example, the bucket isn't activated or `external_storage_id` doesn't name External Storage, Anthropic's record of a bucket, in the organization. Activate the bucket or correct the ID and resend, or contact your Anthropic account team if `message` gives another reason.